For months, a solo developer behind a furniture-assembly help app has appended a row to a spreadsheet after every call to Claude in Microsoft Foundry. The sheet records timing, failures and a rough cost guess, and it has grown too large to open comfortably.

Standard Azure tools cover this job for Claude usage in Foundry, and each one answers a different question. Azure Monitor tracks API usage, latency and error rates, which replaces the timing and failure columns. Azure Log Analytics queries and analyzes request/response logs, so it suits digging into one troublesome exchange. Cost Management monitors and forecasts the costs associated with Claude usage, taking over from the guesswork. Azure's logging services are configured within his own Azure subscription, and Anthropic recommends logging activity on at least a 30-day rolling basis.